**I'd expect Doctolib paid more per pull request after moving its coding agents from Sonnet to Opus. Correct?**

The reverse happened in Doctolib's tests. To choose a model for its remote coding agents, which handle pull request reviews, risk analysis, security checks, post-merge checks and implementation, the Doctolib team ran A/B tests across a set of real tasks. Claude Opus 5.5 produced clearly better results than Sonnet 5.0, the agents' previous default, at 2.5 times lower cost per pull request, according to Anthropic's case study. Doctolib then made Opus 5.5 the default for the remote agents and favored it for high-impact tasks. Staff Product Manager Jean-Claude Kuo said of this work: "For these tasks, the quality of the final result is not negotiable."